**EFS bucket replacement: order of operations**

An Enterprise Frontier Safeguards (EFS, beta) bucket on Claude Models on Google Cloud (Google managed) holds retained prompts and responses. A platform replaces it in this sequence:

1. Answer the bucket's open Safety Cases (possible misuse found by automated review) and wait for them to close.
2. In `main.tf`, add a second module block and output with new names, then rerun the Terraform commands.
3. Configure notifications for the new bucket.
4. Sign in as an admin and save the new bucket.

The old bucket must stay working until it expires.